**Is Claude Opus 5.6 on Bedrock open to every GovCloud customer, or is there a gate?**

There's a gate. In AWS GovCloud (US), Amazon Bedrock offers Claude Opus 5.6 only to customers who are eligible for Enterprise Frontier Safeguards, and only with zero data retention, so the 30-day retention route isn't available there. Eligibility is what counts: you don't set up Enterprise Frontier Safeguards in order to get this access. To find out where you stand, ask your AWS account team whether your account can use Claude Opus 5.6 in AWS GovCloud (US).